Ready to release a Swift app that calls Claude through Apple's Foundation Models framework? A team with its own back end can route requests through a proxy there, while a team without one can use App Attest. One of the two is required to ship. The App Attest route adds an early step: checking models and data retention ahead of picking a model. Both options belong to Claude for Foundation Models, which is in beta.